**sysVI is the spatial deconvolution model in the scvi-tools skill, right?**

No, that role belongs to DestVI. In the model selection guide of the scvi-tools skill, part of Anthropic's Bio-Research plugin, DestVI is listed for spatial data paired with a single-cell RNA (scRNA) reference, and its primary use is cell type deconvolution. The guide assigns sysVI to cross-technology data instead, where it performs system-level batch correction; the skill's decision tree points to it for strong cross-technology batch effects. A third specialized model, veloVI, is the guide's choice for RNA velocity, with transcriptional dynamics as its use case. Their reference files are `references/spatial_deconvolution.md`, `references/batch_correction_sysvi.md` and `references/rna_velocity_velovi.md`, for DestVI, sysVI and veloVI respectively.